**Q: I'd love to get the visuals done for my initiation report. How many charts does Anthropic's initiating-coverage skill make, in what format, and what has to be finished beforehand?**

A: Chart Generation is Task 4 of the initiating-coverage skill in anthropics/financial-services. It produces 25-35 charts as PNG/JPG images and delivers them in a .zip file, which is the task's only deliverable. The skill's task table lists the prerequisites as Tasks 1, 2 and 3 plus external data. In plain terms, that means the company research, the financial model and the valuation analysis come first. Claude is told never to execute Task 4 without verifying that its required inputs exist.